Last week a clinic-scheduling team shipped a release with rounder buttons and a new dropdown. Today Jonas, a UX researcher, asks Claude for a prototype to use in user interviews, and the old square buttons show up.

The likely cause is a stale copy. The team's Claude Design prototypes draw on a design system, which keeps colors, type and components in one place in Claude. A design system synced from code keeps a copy of the components from the last sync. If that sync came before the release, the copy still holds the earlier buttons.

The fix is to sync the design system again after a release. Jonas's team can add "sync the design system" to its release routine so that Claude builds new designs from the updated component library.